**I'm our maintenance lead, and I'm wary of an AI touching tickets. My understanding is that the breakdown-diagnosis skill in Claude for Manufacturing leaves our systems alone. Is that right?**

Yes. Everything that the breakdown-diagnosis skill in Anthropic's Claude for Manufacturing plugin produces is a draft, and the technician or planner is the one who applies it. The skill tells Claude to write nothing back to any system of record. It is explicit about tickets: "Never update a maintenance ticket automatically." A diagnosis arrives as output for the technician to read and act on, so a maintenance ticket changes only when someone on your team changes it.